At a ticketing company, the events team writes Java, the venues team writes Go and the refunds team writes Ruby. All three want long Claude chats with small requests, and the architect worries that each language will need different recovery logic.

It will not. The SDK helper for message threads (a beta Messages API feature that keeps a conversation on the server briefly) behaves the same in C#, Go, Java, PHP and Ruby as in Python and TypeScript. Besides sending a turn, it offers streaming a turn, `append`, `update`, `fork`, `params`, a tool runner on the thread, and structured output.

Each team needs a release that has the helper: Python 2.2.0, TypeScript 1.2.0, Go v2.2.0, Java 3.2.0, C# 13.2.0, PHP 1.2.0, Ruby 2.2.0, or later. The Rust SDK has the `thread` parameter but no helper.